Someone who keeps deal documents in a Papermark data room, a secure workspace for such files, can manage those rooms and their tracked documents from within Claude. The connection comes through a plugin in the Claude marketplace, and its listing promises "No context switching." That plugin is called Papermark, and its page is claude.com/marketplace/plugins/papermark.